Meera runs operations at a mid-sized wealth management firm, and her managing partner has asked her to work out how the firm might bring an AI assistant into daily work. She wants three things before the next meeting: an overview of the products available, evidence that other financial companies have used them, and practical advice on introducing the tool to staff.

Anthropic publishes a guide on claude.com aimed at firms like hers, titled "Claude for the financial industry". It walks through each product, offers customer examples from across the financial industry, and gives tips on how to roll out Claude inside a firm. Those three parts line up with Meera's three questions. The guide is listed as a 24-minute read, so she can finish it before the meeting.